**Giving each MCP server its own request timeout (Claude Agent SDK, TypeScript)**

When a host sets MCP (Model Context Protocol) servers through the `mcp_set_servers` control request, it may want a different request timeout for each one. The Claude Agent SDK for TypeScript made that possible in release 0.3.198 with a per-server option. The option is named `request_timeout_ms`, and it is available from that version onward.